An open-source maintainer notices that one of his background coding tasks has stopped to ask him something. He would like to read the question and answer it without losing sight of everything else he has running. Agent view in Claude Code, the session list Anthropic introduced on May 11, 2026, handles this with a feature called peek. Selecting a session in the list lets him peek at its last turn. If that session is waiting on a decision, he answers inline, and the session picks back up. He stays in agent view throughout. In practice he runs `claude agents`, selects the session that needs his input, reads its last turn, and gives his reply there.